Priya administers Claude Enterprise for a clinic network that already has a Business Associate Agreement (BAA) with Anthropic. Staff use chat, engineers want the terminal and browser-based coding sessions, and she wants one setting that brings these under the agreement together.

That setting is the unified HIPAA configuration, an organization setting on Enterprise plans. Under it, the BAA can cover:

- Chat
- Claude Code (local mode), meaning the terminal and the Code tab of Claude Desktop
- Cowork (local mode), meaning Cowork in Claude Desktop
- Unified Claude, which combines chat and Cowork
- Claude Code cloud sessions, such as Claude Code on the web
- Scheduled tasks that run in the cloud
- Remote Control

The Primary Owner applies it, and the four cloud features count as covered only once an Owner has them on. Some features fall outside it. Cowork in the cloud, for example, is not included.